**Why a colleague's chats don't arrive in Claude Desktop on 3P**

Someone who shares a claude.ai workspace with colleagues will not find those colleagues' content after bringing history into Claude Desktop running in third-party (3P) mode. The reason is that the export is personal. What it carries is limited to the conversations, projects, and memory of the user who imports. This "your data only" rule applies to the claude.ai import that the Claude Desktop import wizard performs.